**Message thread storage: three items plus file references**

A message thread (beta, Claude Messages API) retains the conversation that the API sends to the model, the `system` and `tools` values from the create request, and a fingerprint of the fixed fields, which the API uses to check later requests. Files are different: the thread holds them by reference only. Every file that the conversation uses must stay available for as long as the thread is in use.